**How a session points at an agent in Claude Managed Agents**

Claude Managed Agents, a beta API used with the `anthropic-beta: managed-agents-2026-04-01` header, separates the agent from the session. The agent is the stored definition that holds `model`, `system`, `tools`, `mcp_servers` and `skills`. A session is a run of that agent in an environment. A CreateSession request therefore does not carry those five settings as fields of its own. It refers to an agent through the `agent` field.

That field has three legal forms. The first is a bare string ID such as `"agent_abc123"`, shorthand for the latest version. The second is an object, `{type: "agent", id, version}`, which names a specific version. The third is `{type: "agent_with_overrides", id, version?, ...}`, in which `version` is optional and any of the five settings can be replaced for that one session.

Overriding `model` has two consequences that are easy to miss. The `model` value can be an object of the form `{id, speed?, effort?, inference_geo?}`, and the session honors what the override object contains:

- **`effort`:** a value written in the override takes effect. The effort level stored on the agent does not follow along. When the override says nothing about `effort`, the session runs at the default effort level of the model that the override names.
- **`inference_geo`:** a value written in the override also takes effect. When it is left out, whatever the agent had pinned is cleared for this session.

A developer who swaps the model for a single session and wants the agent's effort level and `inference_geo` pin to stay in force must write both values again inside the override.